A neighbourhood bakery's ordering assistant runs on Ruby, and its developer keeps a separate JSON file describing each function Claude may call. The file and the code have drifted apart twice.

The Ruby SDK's tool runner, a beta helper that runs functions when Claude calls them, removes that file. Each tool is a subclass of `Anthropic::BaseTool` with three parts: `doc` sets the description, `input_schema` names the class holding the expected parameters, and `call(input)` contains the code to run.

```ruby
class CountLoavesInput < Anthropic::BaseModel
  required :a, Integer, doc: "Loaves in the first batch"
  required :b, Integer, doc: "Loaves in the second batch"
end

class CountLoaves < Anthropic::BaseTool
  doc "Add the loaves from two batches"
  input_schema CountLoavesInput

  def call(input)
    (input.a + input.b).to_s
  end
end
```

No JSON schema is written by hand. The Ruby SDK turns these declarations into the appropriate JSON schema format automatically.